**I assumed `action: "reenabled"` on `mcp_tool_policy_updated` shows up any time a tool restriction gets cleared. We cleared one and the field was unset. Why?**

The value is narrower than that. In the Compliance API's `mcp_tool_policy_updated` activity, which records an MCP tool's permission restriction being set or cleared, `action` equals `"reenabled"` when the change lifted the organization-wide block on the MCP server. That is the block a HIPAA configuration places. For every other restriction change, including an ordinary clearing like yours, `action` is left unset. The field is optional and nullable, and `"unspecified"` is its other possible value, so code reading GET `/v1/compliance/activities` should test for exactly `"reenabled"` and handle unset, null and `"unspecified"` without failing.